**Getting data into the sandbox and results back out**

*New to this. I'd like Claude to analyze a sales dataset and hand me a chart. What carries the files each way?*

The Files API handles both directions. You use it to upload the dataset for analysis, Claude's code execution tool processes it in a sandboxed container, and you use the Files API again to download the files that code execution creates. The download endpoint is `GET /v1/files/{file_id}/content`, or `client.files.download()` in the Python SDK. Watch the billing: if files are included in a request, execution time is billed even when the tool is not called, because they are preloaded onto the container. Code execution is free when the request includes `web_search_20260209`, `web_fetch_20260209` or later versions.